A reviewer reads that a server accepts a message "too early" and asks who decided the right order. The Early Reachability Audit in the Claude Security plugin for Claude Code records where each ordering requirement came from.

A requirement is spec-verified when checked against a copy of the protocol's written definition inside the target; no documentation is fetched and nothing outside the target is read. It is spec-recalled when quoted from knowledge with no such copy. Without a written definition, it is code-reconstructed from the code's own declared intent: state enums, assertions, comments and the handling of the symmetric peer. Where neither a written definition nor declared intent exists, the message type is unconstrained. Recalled and reconstructed requirements are weaker evidence and are marked as such, so the reviewer can weigh the claim by its label.